Beatriz, a release coordinator, is about to send a planning page from Claude Code to another department. The name on it is accurate but not what her colleagues call the project, and she wonders where it came from and whether she can change it.

For a Claude Code artifact, a live web page published from a session to claude.ai, Claude chooses the title itself. It also picks a browser-tab icon that matches what the page is, such as a chart or a calendar. The title matters because it appears in her gallery of artifacts on claude.ai and in shared links, so recipients see it. To get something different, Beatriz just asks Claude for a specific title or tab icon, for example telling it to title the page "Spring release plan" and use a calendar icon.